Grace handles billing operations at a travel agency. Her team attaches a credit token to some requests, and she notices that the batch jobs never report what happened to it while the ordinary calls always do.

That difference is defined behavior in the beta Messages API of the Claude Platform. `BetaMessageDeltaUsage`, a usage object, has a `fallback_credit` field of type `BetaFallbackCreditUsage` or null, which gives the outcome of the `fallback_credit_token` presented on the request. It is present on every response to a non-batch request that carried a `fallback_credit_token`, in either redemption mode, and absent otherwise.

Batch items accept the token but ignore it, and they carry no outcome object. Grace should look for `fallback_credit` only on non-batch responses whose request included the token.